Recording the workspace of each Claude Managed Agents session can happen at the moment the session is created. The creation response includes a header with the workspace's ID. No special technique is needed, since the accessors used for response headers on the Messages API also work on other Claude API endpoints, Managed Agents included. The header to read is `anthropic-workspace-id`.